The Trimble SketchUp listing in the Claude marketplace states, "No modeling experience required to get started." The claim concerns the SketchUp connector for Claude, which turns a conversation into a 3D model. A user begins by describing what they want to build, and Claude generates the model. The listing makes this claim specifically about getting started with the connector.